**Finding out why cloud credentials didn't load**

An SSO session may have expired, a sign-in may have been revoked, or application default credentials may be absent from the machine. Any of these can keep Claude Code from obtaining cloud credentials, and the error tells you which one occurred. A revoked sign-in shows up as `invalid_grant`, while absent application default credentials show up as `Could not load the default credentials`. Look for this detail after the `·` that follows `Could not load AWS credentials` or `Could not load Google Cloud credentials`.